A game studio reaches Claude through Google Cloud, in the Anthropic managed form. Its developer, Lucía, wants to register players so that requests can carry an ID for each one, and she is unsure how the usual path fits under a Google hostname.

The call is Create User Profile, `POST /v1/user_profiles`, which registers an end customer and returns that ID. On Google Cloud (Anthropic managed), the full address is:

```
https://claude.googleapis.com/v1/projects/$ANTHROPIC_GOOGLE_CLOUD_PROJECT/locations/global/claudeOrganization/invoke/v1/user_profiles
```

The project goes in `$ANTHROPIC_GOOGLE_CLOUD_PROJECT`, the location segment is `global`, and the API path `/v1/user_profiles` follows `claudeOrganization/invoke`. The header `anthropic-version: 2026-10-21` stays as it is on api.anthropic.com. The JSON body is also the same, with `name` and `metadata` at the top level and details such as `country` and `reference_id` inside `external_user_details`. The bearer token differs: Lucía sends a Google access token instead of an Anthropic API key.